A video-game localization team's agent calls the team's glossary function without trouble, then stalls when it uses a built-in tool. The TypeScript client's `switch (event.type)` covers only `agent.custom_tool_use` and `session.status_idle`.

In Claude Managed Agents, built-in tools and MCP tools arrive as their own event types, `agent.tool_use` and `agent.mcp_tool_use`. A call pauses with `evaluated_permission` set to `"ask"` under the `always_ask` policy, or under `auto` with no determination. A loop lacking these cases never answers, so it needs this added branch:

```typescript
case "agent.tool_use":
case "agent.mcp_tool_use":
  if (event.evaluated_permission === "ask") {
    await client.beta.sessions.events.send(session.id, {
      events: [
        {
          type: "user.tool_confirmation",
          tool_use_id: event.id,
          result: (await approve(event)) ? "allow" : "deny",
        },
      ],
    });
  }
  break;
```

The developer writes `approve()`, asking a person or applying a rule. An unattended run should answer `deny`, and the client should never allow every paused call.